**Is it enough to rerun only the failing cases?**

After a fix aimed at a few failures in a Claude-powered app, rerunning just those cases might look like a shortcut. The resulting score, however, would not cover the same set as earlier rounds, and the history of scores is meant to be compared directly. For that reason the Run step of `/claude-api hillclimb` executes the full eval each round: all cases, each repeated the chosen number of times (the rep count).